# Application review: a constrained product in the Cyber Verification Program

A company approved for Defense Access in Anthropic's Cyber Verification Program (CVP) built an alert triage tool on Claude for its customers. A colleague reviewed the draft external use application and left these comments.

**Timing and scope.** The organization is already approved for a CVP tier, so it can apply in the Verification Portal. The draft covers two products, though, and every service or product needs its own approval. Split it into two applications.

**Type.** A constrained product is one that customers use for defensive security work without being able to direct the model or see its raw output. The triage tool meets that definition. The chat box planned for the second product would let customers prompt the model, which makes it an unconstrained product, and approval for that type isn't available yet.

**Tier and retention.** Constrained product applications are accepted for Defense Access. Data retention is required, so confirm that it is on.

**Missing items.** The draft says what the product does but not who uses it or how customers interact with it, and all three are needed. Add links to the product. Supporting materials are optional. The security contact is listed, but the name and title of the company officer who signs off are blank.

**Ongoing obligations.** Products and services approved under the Anthropic Cyber Defender Partner Addendum have to meet the Anthropic Cyber Defender Program Requirements, so read the ones that apply before submitting.